On the university website that Mateo maintains, the "Programs" menu opens only when the pointer rests over it, and clicking it jumps to another page. He needs his test agent to reveal the menu without triggering that jump.

The Claude Messages API browser toolset provides `hover`, which moves the cursor to a coordinate or element without clicking. Its `target` is a `BrowserClickTarget`, so either form works: a viewport coordinate in pixels, or an element reference from a prior `read_page` or `find` result. An optional `tab_id` is accepted as well.

```json
{
  "target": { "type": "ref", "ref": "ref_7" }
}
```

If Mateo has only a position from a screenshot, the target can be `{ "type": "coordinate", "x": 220, "y": 60 }` instead. The related `mouse_move` action also moves the pointer without clicking and goes to a viewport coordinate.